Two different lifecycles exist around the Model Context Protocol (MCP) specification. The stages that the whole document passes through, named Draft, Current, and Final, belong to the versioning guide. The retirement of an individual transport, capability, protocol message, schema type, or normative behavioral requirement in the core specification follows other rules, and those rules make up the MCP Feature Lifecycle and Deprecation policy.